An engineer building a live sports-commentary assistant is drawing a data-flow diagram. The agent fetches match statistics constantly, and the Claude API will prune the old ones. The engineer needs to label when that pruning happens: during the request, or in some later background pass.

With context editing, a beta feature, the edits are applied in real time. This holds for both kinds of edit, tool use clearing (`clear_tool_uses_20250919`) and thinking clearing (`clear_thinking_20251015`). The API edits the context before the prompt reaches Claude, and the application keeps the full, unmodified conversation history.

On data handling, context editing is eligible for zero data retention (ZDR), with restrictions that apply to Covered Models.

To use the feature, the engineer lists a strategy under `edits` in `context_management` and sends the beta header `context-management-2025-06-27`.